Amazon Bedrock (bedrock-runtime) counts as its own platform for Claude's Messages API, distinct from the platform named simply Amazon Bedrock. Claude Platform on AWS is separate from both, which makes three AWS platforms in total. The Messages API, which lets developers prompt Claude models directly, has the status Available for all models on every one of the three.